Aisha, a technical writer, asked Claude how her company's service authenticates requests. The reply mentioned a token refresh step she didn't follow, and she considered giving up and booking time with an engineer.

She had added the code to a Claude project, a workspace where several chats share background documents, using Claude's GitHub integration. One recommended practice for working with repository content this way is to iterate and refine: when an initial response needs clarification, ask follow-up questions.

So Aisha writes back in the same chat: "Which file triggers the refresh, and what happens if it fails?" After that answer she can narrow further. Her follow-ups should concern what the integration retrieves, which is file names, file contents, and branch content. A question about which pull request introduced the refresh falls outside what Claude sees.